Volunteers at an animal shelter want friendly adoption blurbs generated from short notes about each dog. The shelter's developer works in Python, has an AWS account, and has started assembling signed HTTP requests by hand.

The Python SDK has a dedicated client for Claude in Amazon Bedrock on the `bedrock-mantle` endpoint, which replaces that work. It is installed with the `bedrock` extra:

```bash
pip install -U "anthropic[bedrock]"
```

The class, `AnthropicBedrockMantle`, is imported from `anthropic` and takes the region as `aws_region`:

```python
from anthropic import AnthropicBedrockMantle

client = AnthropicBedrockMantle(aws_region="us-east-1")

message = client.messages.create(
    model="anthropic.claude-opus-5-5",
    max_tokens=1024,
    messages=[{"role": "user", "content": "Write a blurb: Biscuit, 3, beagle, loves naps."}],
)

print(next(block.text for block in message.content if block.type == "text"))
```

The reply's `content` holds blocks. The last line walks through them and prints the text of the first block whose `type` is `"text"`, which here is the blurb.